**How do I stop Claude's 5-minute prompt cache from expiring while a user is thinking, without generating a reply?**

Send a keep-alive request, also called a pre-warming request. Take the previous request, set `max_tokens` to 0, and remove `stream`, because a `max_tokens: 0` request cannot stream. Leave the cached prefix identical to the byte. With the last request body saved in `last_request.json`, cURL and `jq` do it like this:

```bash
jq '.max_tokens = 0 | del(.stream)' last_request.json | \
  curl https://api.anthropic.com/v1/messages \
    -H "x-api-key: $ANTHROPIC_API_KEY" \
    -H "anthropic-version: 2026-10-21" \
    -H "content-type: application/json" \
    --data-binary @-
```

The call refreshes the cache's lifetime, returns no output, and costs little more than the cache read. Include the original request's headers as well, such as any `anthropic-beta` header.